**Q: Does my agent's main Claude model have to write the compaction summaries too? I'd like something cheaper doing that job.**

It does by default, but you can change that. The `compaction_control` parameter of the Anthropic Python SDK tool runner (`client.beta.messages.tool_runner`, SDK 0.74.1 or later) has an optional `model` field that chooses the model used for summarization. When you omit it, the main model summarizes.

```python
compaction_control={
    "enabled": True,
    "model": SUMMARY_MODEL,
}
```

Here `SUMMARY_MODEL` is your own variable holding the summarizing model's ID. The Claude Cookbook tutorial of November 24, 2025 names summarizing with a different, cheaper model as one reason to pick SDK-based compaction, while recommending server-side compaction in general for Opus 4.6.